Events are visibly arriving in the network log of a birdwatching field-guide app, yet its reply pane never fills. The handler was copied from an older Messages API project: it opens a buffer on each content block's start, appends on `content_block_delta`, and flushes on a stop event. The app now runs on Claude Managed Agents.

Event deltas (beta) use a different wire format from Messages API streaming, and the difference is intentional. A previewed `agent.message` gets one `event_start` followed only by `event_delta` events. The delta type is `content_delta`, not `content_block_delta`. No per-content-block start or stop events exist, and the previewed event has no stop event either.

The handler needs three changes: create a buffer on the first delta for each `(event_id, delta.index)`, append `delta.content.text`, and finish on the buffered `agent.message` or on `span.model_request_end`.